**Command hook output and when Claude Code stops reading it**

A command hook that isn't async has a limited window for output: Claude Code finishes reading shortly after the hook's own process exits. If the hook hands its decision to a background process and exits, a deny that arrives after reading has stopped doesn't block the tool call. The safe order is to print the decision first and start any background process afterward, with that process's stdout and stderr redirected.